Priya runs operations at a small logistics firm and is writing a script that posts shift updates into her team's Zoom chat channels under her own name. She has created the app but has not yet given it permission to do anything.

The Zoom plugin's team-chat environment setup guide, in the `partner-built/zoom-plugin` folder of the anthropics/knowledge-work-plugins GitHub repository, says that user-level messaging runs on the Zoom Team Chat API. Its permissions, called scopes, have to be added by hand. On the app's **Scopes** page she adds four:

- `chat_message:write` sends messages.
- `chat_message:read` reads messages.
- `chat_channel:read` lists channels.
- `chat_channel:write` creates and manages channels.

The manual step separates this API from the Chatbot API, whose scopes Zoom adds automatically once Team Chat Subscription is enabled.